**Decision guide: dataset or raw export in claude-for-manufacturing**

Some skills in the claude-for-manufacturing plugin read both the consolidated dataset (the joined workbook that `data-consolidate` emits) and a raw export from a plant system. Reading two sources is how one report ends up with two different numbers for the same thing, so the dataset's contract settles which one to use in each case.

**Is the question which part, work order, lot or asset?** Use the dataset. Its keys are normalized and its mismatches classified. A raw export's key is unnormalized by definition, and preferring it silently brings back the drift that `data-consolidate` just resolved.

**Is the question what was measured, such as a sensor reading or an inspection measurement?** Use the raw export. It holds the value as recorded, which is the reason the skill went to it.

**Is the data a high-frequency trace, such as a sub-second spindle-load curve?** Do not look for it in the workbook. There is deliberately no sensor tab, because such a curve is not an entity keyed on an anchor and including it would make a workbook nobody can open. `root-cause-capa` gets traces from the historian export.

**Do the two disagree on a count?** Do not choose. The gap is a finding about the export. Report both numbers, say which came from where, and let the plant say which system is right. Citing `absent-is-not-zero.md`, the contract calls quiet resolution the failure mode, because a supervisor who reads one number never learns there were two.

**In every case,** name the origin of the number. Each dataset tab carries `source_system` and `source_ref` for this purpose, and a figure taken from a raw export carries its file and row in the same way.